**Q: We run Claude on Vertex AI and want OpenTelemetry traces. Can we get them, and can Anthropic's side send spans too?**

You can get one of the two kinds. SDK spans are emitted in your application by the SDKs, and they are in beta on the Claude API, Claude Platform on AWS, Amazon Bedrock, Google Cloud Vertex AI and Microsoft Foundry.

API spans, which are set up through destinations, cover the Messages API and Managed Agents. They are in beta on the Claude API and Claude Platform on AWS only, so Vertex AI, Bedrock and Foundry lack them. Where supported, you add a destination through the Admin API or the Console. On Claude Platform on AWS, go through Amazon's gateway with SigV4 and IAM, or use the Console.